The Zoom plugin is a partner-built Claude plugin kept in Anthropic's knowledge-work-plugins repository on GitHub, and it is meant for planning, building and debugging Zoom integrations. Its video-sdk skill contains a page titled macOS Lifecycle Workflow, stored at `partner-built/zoom-plugin/skills/video-sdk/macos/concepts/lifecycle-workflow.md`. That page sets out the order in which a Zoom Video SDK app on macOS carries out its steps, from fetching a token to cleaning up after the session.